"Unlikely to be related" and "Not Related" are the two lowest categories in the five-category example scale of the NIH/FDA protocol template in Anthropic's clinical-trial-protocol skill (anthropics/healthcare repository). The first applies when an event's timing relative to administration of the study intervention makes a causal relationship improbable and other drugs, chemicals or underlying disease provide plausible explanations. The second applies when the adverse event is completely independent of administration and/or evidence exists that it is definitely related to another etiology. For "Not Related", the clinician must document an alternative, definitive etiology.